The Python program for streaming thinking summaries on the Claude API has three parts: a `with client.messages.stream(...)` block that sends the request, a `for event in stream` loop, and a `match` on `event.type`. A `content_block_start` event prints the block's type, and a `content_block_delta` event prints summary or answer text immediately. This Anthropic Python SDK version uses `claude-opus-5-6`:

```python
client = anthropic.Anthropic()
prompt = "Is 25% off or a $15 coupon better on a $120 jacket?"

with client.messages.stream(
    model="claude-opus-5-6",
    max_tokens=16000,
    thinking={"type": "adaptive", "display": "summarized"},
    messages=[{"role": "user", "content": prompt}],
) as stream:
    for event in stream:
        match event.type:
            case "content_block_start":
                print(f"\n[{event.content_block.type}]")
            case "content_block_delta":
                delta = event.delta
                match delta.type:
                    case "thinking_delta":
                        print(delta.thinking, end="", flush=True)
                    case "text_delta":
                        print(delta.text, end="", flush=True)
```

On Claude Opus 5.6 the summary prints after a pause, once the reasoning has ended.